**Q: An allow entry in our Claude Tag Bundle is limited to a few paths. Can I turn it into a total block for its hosts without deleting and re-creating it? We use Python.**

One update does it. With the Anthropic Python SDK and the Claude Tag API (beta, Claude Enterprise organizations only):

```python
client = anthropic.Anthropic()

domain = client.beta.organization.claude_tag.bundles.domains.update(
    "apr_01Tk7mWb4XcQ9dF2yLs8Vn3e",
    bundle_id="capp_011CZkZjLP1cWxj5EtMmdgbq",
    match={"ports": None, "methods": None, "path_patterns": None},
    action={"type": "block"},
)

print(domain.action.type)
```

The first argument is the entry's ID. The result is a block entry for every request to the entry's hosts. Keep the three `None` values: switching `action` requires `ports`, `methods`, and `path_patterns` in the same request, and `None` satisfies that. Without them you get `400` with no error code. Read-only entries reject the update with `domain_read_only`.